**Reading live previews from two subagent streams: shared buffer or separate, and when do I stop?**

Keep them separate. When you read live previews from subagent thread streams in Claude Managed Agents (beta), run one accumulator per connection. An accumulator is the part of your client that collects incoming text deltas into the preview. With two subagent streams open, you have two connections and so two accumulators.

Each connection is a thread stream opened with the preview opt-in:

```
GET /v1/sessions/{sid}/threads/{tid}/stream?event_deltas%5B%5D=agent.message
```

Exit the read loop when `session.thread_status_idle` arrives. That event means the thread is awaiting input or is paused at the session's shared budget, so check its `stop_reason` as you leave the loop. A value of `budget_reached` indicates the budget pause.